**`status.completed_at` in Claude Academy enrollments**

`status.completed_at` records when a member completed a Claude Academy course, in UTC. In enrollments read through the Admin API, the field exists only when `status.type` is `completed`. Even there its value can be `null`, which means that the completion date isn't known. An unfinished enrollment has no such field at all:

```json
"status": {
  "type": "in_progress"
}
```